# Worked example: a weather notification written by Claude

A weather app on Claude Platform sends Claude's reply, exactly as written, in a push notification that people read on their lock screen at 7 AM. Its prompt holds one line of task and some data:

```
Write a notification for this forecast.

City: Portland
Morning: cloudy, 48°F
Afternoon: heavy rain from 3 PM
Wind: gusts to 35 mph
```

**Find the gaps.** Suppose a colleague who has never seen this app must write the notification from those lines alone. They would want to know where it appears, who reads it and when, how long it may be, and what it has to stick to. Anything that would confuse that colleague will confuse Claude too.

**Sort the answers.** A clear and direct prompt gives Claude context, an output format, and constraints, and each of the colleague's questions belongs to one of the three.

- *Context:* the reply is a push notification, sent as written and read on a lock screen at 7 AM.
- *Output format:* this part describes what the reply looks like, including its length and whether Markdown such as bold text or a list is allowed. Here the notification has to fit on a lock screen.
- *Constraints:* these state what the reply must stick to or leave out. The same prompt runs every morning with a new forecast, so they have to suit any day's data.

**Why the format and destination matter.** A dental reminder prompt shows the risk of skipping them. It never said that the reply would be a text message, and Claude's recorded reply used asterisks for bold and hyphens for a list. A phone shows that Markdown syntax as plain characters.